**Sticky routing: what it does for later turns**

"Sticky routing" names the way Claude Platform's server-side fallback holds a conversation on the model that answered a refused request. Server-side fallback is the option that a request turns on through its `fallbacks` field, set either to a list of permitted models or to `"default"`. If Claude Fable 5.1 declines and `claude-opus-5` replies in its place, sticky routing keeps the conversation with Claude Opus 5. Client-side fallback reaches the same result differently, through its fallback state. Claude Haiku 5.5 has no server-side fallback at all.